**Verification failures (MCP Skills extension)**

A verification failure in the MCP Skills extension (`io.modelcontextprotocol/skills`) is a mismatch in digest, size, frontmatter or manifest between a skill's entry and the content a host received. It is a host-side condition, not a protocol error. The host responds by rejecting the content and refreshing the skill entry, which is done with `skills/get`.